# The List Work Items endpoint of the Claude API

List Work Items is a beta endpoint of the Claude API that returns the work items in one environment. A client calls it with `GET /v1/environments/{environment_id}/work`. The single path parameter, `environment_id`, is a string that names the environment being read. The bearer token on the request is the environment key, and a Claude API key is rejected. On Claude Platform on AWS and on Claude Models on Google Cloud (Anthropic managed), the platform's credentials are used instead.

A successful call returns a `BetaSelfHostedWorkListResponse` object with two members. The first, `data`, is an array whose elements are `BetaSelfHostedWork` objects, one per work item. The second, `next_page`, is a string or null and holds an opaque cursor for fetching more results.

An example 200 response, with placeholder text in most fields, looks like this:

```json
{
  "data": [
    {
      "id": "id",
      "acknowledged_at": "acknowledged_at",
      "created_at": "created_at",
      "data": {
        "id": "id",
        "type": "session"
      },
      "environment_id": "environment_id",
      "latest_heartbeat_at": "latest_heartbeat_at",
      "metadata": {
        "foo": "string"
      },
      "secret": "secret",
      "started_at": "started_at",
      "state": "queued",
      "stop_requested_at": "stop_requested_at",
      "stopped_at": "stopped_at",
      "type": "work"
    }
  ],
  "next_page": "next_page"
}
```

Thirteen fields appear on this item. The name `data` is used at two levels: the outer one is the list of items, and the inner one is an object on the item with an `id` of its own. The name `type` also occurs twice, reading `"work"` on the item and `"session"` inside the inner `data` object. The item shown has the state `"queued"`, and its `metadata` object maps a key to a string value.